"Literature & Data Sources" is one of three groups into which the `start` skill of Anthropic's bio-research plugin sorts MCP servers, the plugin's data source and tool connections. It has four entries, each written as a `~~` placeholder:

- `~~literature database` for biomedical literature search
- `~~literature database` for preprint access in biology and medicine
- `~~journal access` for academic publications
- `~~data repository` for collaborative research data (Sage Bionetworks)